**Installing a Claude Code plugin from a marketplace that has not been added yet**

A user may want a plugin whose marketplace is not yet set up in Claude Code. From version 2.1.275 (September 17, 2026), the install command could name the marketplace's source directly, and Claude Code responded with an offer to add the marketplace before going on to the plugin installation. The command that did this was `/plugin install <plugin> --marketplace <source>`, with the plugin's name and the marketplace source filled in.